**Q: I assumed scheduled tasks in Claude were an Enterprise-only feature. I'm on Pro. Am I out of luck?**

You aren't. Scheduled tasks, which run a prompt automatically on a recurring schedule or on demand, come with every paid Claude plan: Pro, Max, Ultra, Team, and Enterprise. They work both in Claude Cowork and in the new Claude experience, the version of Claude that combines chat and Cowork. One caveat applies to organizations rather than to you: on Team and Enterprise plans, admins control access to Cowork through an admin toggle, so a colleague on one of those plans depends on that setting.